`abofles` is the component of the Abo Fles plugin (Claude marketplace) that makes the per-subagent choices. It picks a model from haiku, sonnet, opus or fable and an effort level from low to max. The listing says it does this for every subagent in coding, design and marketing work, with software, UI/UX, graphic, video, motion, 3D and social work among the areas named.